# Letter to a new backend engineer about federation scopes

Welcome aboard. You asked why our services no longer hold workspace API keys and what the `oauth_scope` field controls.

We use Workload Identity Federation on Claude Platform. A service presents a JWT from our identity provider, a federation rule evaluates it, and Anthropic returns a short-lived access token. The rule's `oauth_scope` settles which Claude API endpoints that token may call. Five values exist: `workspace:developer`, `workspace:inference`, `workspace:manage_tunnels`, `org:admin`, and `flagged_messages:read`. You will mostly work with the first two.

Either of those lets a service use Messages, with streaming and token counting, and Models inside the rule's workspace. The difference lies in the rest. `workspace:developer` reaches every non-administrative endpoint in the workspace, which brings in Managed Agents and their sessions, Files, and Skills. `workspace:inference` stays with the inference endpoints, a group that includes the OpenAI-compatible chat endpoint.

For the two services you are migrating:

1. The document pipeline uploads Files and manages Skills. Give it a `workspace:developer` rule in its current workspace, which matches the access its old workspace API key had.
2. The tagging worker only sends prompts to Claude and reads the replies. `workspace:inference` is intended for a workload like that, one that never manages Files, Skills, or other resources.

If someone later adds a Files call to the tagging worker, that request will return HTTP 403, because the endpoint falls outside the token's scope. When you see a 403 on a federated token, compare the endpoint with the rule's `oauth_scope` early in your debugging.